**I'm new to administering Claude Desktop on 3P. What counts as "non-essential" telemetry, and can I stop it?**

Non-essential telemetry in Claude Desktop on third-party (3P) is product-usage analytics: feature adoption, session counts, and UI interactions. Anthropic uses it to understand how the app is used in aggregate, and it holds no prompt or response content. In version 20.3155.0 or later, it can include a new user's answer to the question about what kind of work they do. On Claude Platform on AWS and on Claude Models on Google Cloud (Anthropic managed), Anthropic can link usage metrics to your organization's workspace.

To stop it, set `disableNonessentialTelemetry` to `true`, and no product analytics leave the device.